An eval for a Claude-powered flight rebooking agent finishes with fewer scored cases than expected. The developer suspects the booking tool threw exceptions but has no record of what happened.

In the runner layout used by `/claude-api build-eval`, an `errors.jsonl` sidecar file captures attempts that failed before producing anything scorable. Covered failures include an API error that persists after retries, a tool exception, hitting the per-case wall-clock ceiling, a grader crash, and a served-model mismatch, where the response came from a different model than requested.

The runner writes one line per failed attempt. Each line holds the failure class and retry count, plus `model` and `usage` if the call completed, since billed-but-failed spend still counts. The eval report then shows the error count per variant next to the case count, so the missing rebooking cases are visible and explained.